`--mcp-config`, `--strict-mcp-config`, `--settings`, `--setting-sources`, `--add-dir`, `--plugin-dir`, `--fallback-model` and `--allow-dangerously-skip-permissions` are the Claude Code launch flags that carry through when you move a session to the background. Because they persist, the backgrounded session keeps the MCP servers, settings and fallback model it was launched with. Directories added mid-session with the `/add-dir` command carry through too. A background session is a full conversation running without a terminal, visible in agent view (`claude agents`), which is in research preview.